A transcript is the asset generated by one of the three AI Companion features in the Zoom Meeting SDK for Windows, the one that offers AI Q&A about the meeting. Its identifier is `QUERY`. This pairing of feature and asset comes from the summary table of the Windows AI Companion guide in the partner-built Zoom plugin for Claude, found in Anthropic's knowledge-work-plugins repository. The other two rows of that table, `SMART_SUMMARY` and `SMART_RECORDING`, list different assets.